A newly hired general counsel at a sporting-goods company suspects that the list of upcoming due dates hides deeper trouble: marks registered to the wrong entity, brands nobody monitors, products that may have left the market. A deadline report alone won't surface these. The portfolio skill in the ip-legal plugin of Anthropic's claude-for-legal repository has a broader health check for this:

```
/ip-legal:portfolio --audit
```

The audit covers six areas. It looks at deadline hygiene, registration gaps, owner inconsistencies, the expiration horizon and unwatched marks. It also raises use-in-commerce questions on marks approaching their §8 filing, the US Declaration of Use. As with every output of the skill, computed deadlines are reference only and should be verified with the relevant registry before filing or paying.